Sales Analytics Agent, a Claude marketplace plugin for preparing Salesforce pipeline reviews, lists three included components besides its salesforce-ask skill. PostToolUse is described as running after a tool call. SessionEnd is described as running when a session ends. The third entry under "What's included" is UserPromptExpansion.